**Q: What does the GL Reconciler plugin for Claude actually do?**

GL Reconciler is a plugin in the Claude marketplace, listed at claude.com/marketplace/plugins/gl-reconciler, and its job is general ledger reconciliation. "GL" stands for general ledger. Its listing sums it up in one line: it "finds breaks, traces root cause, routes for sign-off." A break is a mismatch that turns up when the general ledger is compared with a subledger. That line describes three steps in order: detect the mismatches, work out where each one came from, and send the results on for approval. The listing has an "Add to Claude" button for installing it.